**How a Plugin stays in a Claude Tag Bundle during an update**

Because an update overwrites a Claude Tag Bundle's whole Plugin list, a Plugin survives only if it appears in the new list. Resending the existing entry unchanged is enough, and retaining it this way is always allowed. For instance, a request that adds one Plugin lists the Bundle's current entries together with the new identifier. In the Claude API's beta Update Bundle Plugins method, that list is the `plugin_ids` body parameter.